**Q: My understanding is that by December 2024 Claude's prompt caching was generally available everywhere, including Bedrock and Vertex. Is that right?**

Only partly. In an update dated December 17, 2024, Anthropic said prompt caching was Generally Available on the Anthropic API. For the two cloud platforms, the same update described it as available in preview: in Amazon Bedrock and on Google Cloud's Vertex AI. So as of that date the general availability applied to Anthropic's own API, while Bedrock and Vertex AI offered a preview. Prompt caching is the feature that caches frequently used context between API calls, and the update was added to Anthropic's article "Prompt caching with Claude," which had originally announced it as a public beta.